**Are citations from the Claude API guaranteed to point at real text?**

*I've been prompting for source references and validating them myself. If I use the citations feature, can a reference point to something that isn't in my documents?*

No. With the Claude API's citations feature, citations are guaranteed to contain valid pointers to the documents you provided. The guarantee comes from how they're produced: the API parses each citation into a defined response format, such as a character range for plain text or a page range for a PDF, and it extracts `cited_text`, the field holding the quoted passage, directly. That makes the feature more reliable than asking Claude in a prompt to cite its sources, where the API does no such parsing or extraction.